In a 3D-print farm's job scheduler, the agent loop opts in to a beta on its opening call only and sends every follow-up call without it. The author assumed that opting in once would cover the whole conversation.

The feature involved is Claude's progress updates, the notes between tool calls that the Messages API fills in when `thinking.display` is `"updates"`. It is in beta, and the `thinking-display-updates-2026-08-18` beta goes with each request, including those that return tool results. In Python, the argument belongs inside the loop:

```python
response = client.beta.messages.create(
    model="claude-opus-5-5",
    max_tokens=16000,
    thinking={"type": "adaptive", "display": "updates"},
    betas=["thinking-display-updates-2026-08-18"],
    tools=tools,
    messages=messages,
)
```

Here `client` is `anthropic.Anthropic()`, while `tools` and `messages` are the scheduler's own lists. On data handling, progress updates are eligible for zero data retention (ZDR), with one exception to note: restrictions apply to Covered Models.